`client.beta.messages.tool_runner()`, the tool runner of the `anthropic` Python SDK, lost its `compaction_control` argument in 1.x. That argument configured client-side compaction, and the feature was removed along with it. A 0.x call like the one below breaks after the upgrade. Server-side compaction replaces it, configured through the beta `compact-2026-01-12` and the `context_management` parameter.

```python
# 0.x only
runner = client.beta.messages.tool_runner(
    ...,
    compaction_control={"enabled": True, "context_token_threshold": 100_000},
)
```